Authorizing a web app that runs inside the Zoom client can be done without a browser redirect. The partner-built Zoom plugin in Anthropic's knowledge-work-plugins repository makes this point in its `zoom-apps-sdk` skill, where Authorization appears among the capabilities of the Zoom Apps SDK (`@zoom/appssdk`). The flow that avoids the redirect relies on PKCE, and the SDK's name for it is In-Client OAuth.